# True or false: a news reader with web search

Test your understanding of Claude for Foundation Models, the beta Swift package that serves Claude through Apple's Foundation Models framework on the OS 27 betas. The scenario is a news reader that uses server tools, meaning tools that Anthropic runs on its infrastructure.

**"Web search can only be turned on or off."** False. Both `.webSearch` and `.webFetch` take two optional settings: `maxUses`, as in `.webSearch(maxUses: 5)`, and a `domains` filter written as `.allowing([...])` or `.blocking([...])`.

**"An empty text segment in a response can be a search."** True. Inside a `Transcript.Response` entry, that is how a server tool call appears. Hand each segment to the entry's method to tell them apart:

```swift
for case .response(let entry) in session.transcript {
  for segment in entry.segments {
    if let activity = entry.claudeServerToolActivity(for: segment) {
      print(activity.content)
    }
  }
}
```

The method yields a `ClaudeServerToolActivity` for a server tool call and `nil` otherwise.

**"That method always includes the result."** False. If Claude calls one of the app's client-side tools in the same turn, the server result may show up in a later response, and the method returns a call with no `outcome`. Only `session.transcript.claudeServerToolActivities` joins the two.

**"Overload and rate limiting need separate handlers."** False. HTTP 529 (overloaded) and HTTP 429 (rate limit) both surface as `LanguageModelError.rateLimited`. One handler can fall back to Apple's on-device `SystemLanguageModel` for the turn, queue the request, or offer the reader a retry.

**"A slow request is reported as rate limiting."** False. Passing the configured timeout produces its own case, `.timeout`.